Mei, a graduate student, discovers a package that would let her assistant search the PDFs on her laptop. The description is polished, yet she cannot tell who wrote it.

The package is a local Model Context Protocol (MCP) server, code that would run under her account and could read anything she can. One check to make before installing is identifying the publisher. Mei asks two questions. Can the package be tied to a source repository and to a real maintainer or organization? Does that repository show recent, plausible activity?

These questions matter because lookalike repositories and abandoned projects taken over by a new publisher are known routes for malicious servers. The answers have a limit: a readable repository tells Mei who she is trusting, not that the trust is warranted. If she cannot identify a publisher, the default is not to install.